**What unlinking a GitHub account does to scheduled tasks**

An administrator named Rosa plans to disconnect an old GitHub account from her organization's Claude Code on the web setup. Several colleagues have recurring cloud jobs on its repositories, and she wants to know which will be switched off before she warns anyone.

The answer depends on whose identity each scheduled task runs under. The Claude Code 2.1.334 release (December 1, 2026) changed Claude Code on the web so that unlinking a GitHub account no longer turns off members' own scheduled tasks on its repositories. One exception remained: tasks run under Claude's agent identity are still turned off.

Rosa should therefore sort the affected tasks into those two groups before unlinking. Members' own tasks are not turned off by the unlink, while the people relying on tasks run under Claude's agent identity need advance notice.